`o-xxxxxxxxxx` is the placeholder that stands where Anthropic's AWS organization ID belongs in the published copy of `customer-bucket-setup.yaml`, the seven-role CloudFormation template for a customer-held Amazon S3 bucket under Enterprise Frontier Safeguards (EFS). It marks that copy as reading material. Reviewers can study each role's full policy in it, but nobody should deploy it or lift a trust policy from it, even though its header describes how to deploy. A setup built from the copy fails **Test setup**. The file to run comes from the Claude Console.